Debates over an eval's quality are, surprisingly often, debates about code that does not execute in its current state. A developer reviewing an evaluation suite for a Claude API project can rule this out early in either of two ways: locate a recent file of results, or push a few cases through the whole pipeline once. This preliminary check comes ahead of the detailed checks in an eval health audit.